**Scope of the `tool_result`-only restriction**

The `tool_result`-only restriction on the Claude API forbids text content in a message that answers pending tool calls, but its reach is narrow. It covers programmatic calls, meaning those made by Claude's code through the code execution tool (`code_execution_20260120` or later). Regular client-side tool calls are exempt, and a reply to them may carry text after the results. The `caller` field on a `tool_use` block confirms a programmatic call:

```json
"caller": {
  "type": "code_execution_20260120",
  "tool_id": "srvtoolu_xyz789"
}
```